Release managers, as defined in SEP-3398 (the Model Context Protocol process proposal accepted on 2026-10-14), coordinate each MCP specification release cycle. Every cycle has two of them, a primary and a secondary. The roles rotate: the person who serves as secondary for one release becomes the primary for the release that follows it.